An existing Amazon Bedrock customer might prefer a Claude service that Anthropic itself operates, with charges handled by AWS Marketplace billing and with features usually available the same day. The offering that matches those three traits is Claude Platform on AWS. Anthropic provides a migration guide written for current Bedrock users who want to switch to it.